**Q: There's a directory connector we don't want, and nobody has requested it yet. Can I shut the door on it in advance with the Claude API, and can I change my mind later?**

Both are possible in the beta Claude API through a Connector Request Block, which stops members from asking for a given directory connector.

```
POST   /v1/organizations/connector_request_blocks/{directory_connector_id}
DELETE /v1/organizations/connector_request_blocks/{directory_connector_id}
```

The `POST` call, Set Connector Request Block, blocks one directory connector for the organization whether or not any member asked for it, so no request has to exist first. The `DELETE` call, Delete Connector Request Block, removes the organization's block for that directory connector, and members can then ask for the connector again.